If a stream from a Claude Managed Agents (beta) session shows no `event_start` or `event_delta` events, check whether the request opted in. These live-preview events have to be requested when the server-sent events (SSE) stream is opened. The request names what to preview, either `agent.message` or `agent.thinking`:

```
GET /v1/sessions/{session_id}/events/stream?event_deltas[]=agent.message
```

The switch is the optional `event_deltas[]` parameter, and the endpoint that accepts it is StreamEvents.